Claude Code can run in six kinds of isolated environments: the built-in sandboxed Bash tool, the sandbox runtime, a dev container, a custom container, a virtual machine, and cloud sessions. They range from a lightweight per-command sandbox to a fully separate virtual machine. Isolation limits which files a session can change and what it can reach on the network. It matters most when Claude works with fewer permission prompts or runs unattended. The sandbox runtime is a beta research preview.